**`~/.claude/settings.json` for Claude Models on Google Cloud (Anthropic managed)**

`~/.claude/settings.json`, Claude Code's user settings file, is where you connect Claude Code to Claude Models on Google Cloud (Anthropic managed). Add three variables to its `env` block, creating the file if it doesn't exist:

```json
{
  "env": {
    "CLAUDE_CODE_USE_ANTHROPIC_GOOGLE_CLOUD": "1",
    "ANTHROPIC_GOOGLE_CLOUD_PROJECT": "my-project-id",
    "ANTHROPIC_GOOGLE_CLOUD_WORKSPACE_ID": "wrkspc_01ABCDEFGHIJKLMN"
  }
}
```

Replace `my-project-id` and the `wrkspc_` value with your own project ID and workspace ID. For a single shell or a CI job, set those same three variables in that environment instead of the file.